**Q: I'm new to this and writing my first prompt to have Claude sort my search results. What needs to go in it? I'm tempted to give it a big list of jobs.**

Give it one job. A prompt for re-ranking, the step where Claude reorders merged search results by relevance, should be clear and specific. It needs three things: the user's question, all the documents that seem relevant, and a simple task, which is to return the most relevant documents in order of decreasing relevance. In the hybrid retrieval pipeline from the Claude Academy course "Claude with Amazon Bedrock", the documents you include are the merged results of the vector index and the BM25 index. A closing instruction such as "Return the 3 most relevant docs, in order of decreasing relevance." states the task.